**Risk register: overnight transcript rewriting on the Message Batches API**

The job rewrites long lecture transcripts with Claude Opus 4.7, producing up to 120k words per request.

**Risk 1: output estimated with an outdated ratio.** An estimate based on 750k words per 1M tokens gives 160k tokens, but that ratio describes models before Claude Opus 4.7. The current tokenizer, which Claude Opus 4.7 introduced, yields roughly 555k words or 2.5M Unicode characters per 1M tokens, so 120k words is closer to 216k tokens. The rough guide of 150k words per 200k tokens would also undercount here. *Response:* plan for 216k.

**Risk 2: the job moves to synchronous calls.** The Messages API stops at 128K output tokens. Batches reach 300K on Claude Opus 4.7 and halve the price of both input and output. *Response:* stay on batches.

**Risk 3: the header is dropped.** The 300K limit is a beta feature that depends on the `output-300k-2026-03-24` beta header. *Response:* check for it before submission.

**Risk 4: a cheaper model is swapped in unchecked.** The two lowest-priced current models are Claude Sonnet 5.6, at $2 input and $10 output per million tokens, and Claude Haiku 5.5, starting at $0.10 and $0.50. Each has the same 1M context and 128K max output as Claude Opus 4.7, and each defaults to `medium` effort. Claude Sonnet 5.6 has always-on adaptive thinking and an October 2026 knowledge cutoff; Claude Haiku 5.5 has adaptive thinking and a June 2026 cutoff. The models listed for 300k batch output are Claude Opus 5.5, 5, 4.8, 4.7 and 4.6; Claude Sonnet 5.5, 5 and 4.6; and Claude Haiku 5.5. *Response:* Claude Haiku 5.5 is a candidate, while Claude Sonnet 5.6 is absent from the list.